**The first weeks of the Anthropic Java SDK**

The Anthropic Java SDK (`anthropic-sdk-java`) is the client library that Java programs use to call the Claude API. Its history began on 2024-12-09, when version 0.1.0-alpha.1 carried the initial commit. A series of alpha releases followed before version 0.1.0 appeared on 2025-01-31.

Three January alphas widened the library's API coverage. Version 0.1.0-alpha.7 (2025-01-14) added the endpoint that deletes a message batch. Version 0.1.0-alpha.9 (2025-01-22) added support for the results endpoint and made message roundtripping more robust. Version 0.1.0-alpha.10 (2025-01-29) brought citations, gave the client a `close` method, and introduced the `_queryParams` and `_headers` methods.

Two of those alphas also broke existing code. In 0.1.0-alpha.7, the objects that hold query parameters were switched to use `QueryParams`. In 0.1.0-alpha.10, the methods and variables for union variants received better names. A union is a type whose value takes one of several alternative shapes, and each shape is called a variant.

Unions were also the subject of 0.1.0 itself. That release added helpers for variants of discriminated unions, which are unions where a marker field identifies the variant in use. The helpers covered variants that have exactly one required property.

| Version | Date | Breaking change |
|---|---|---|
| 0.1.0-alpha.1 | 2024-12-09 | none listed |
| 0.1.0-alpha.7 | 2025-01-14 | query params moved to `QueryParams` |
| 0.1.0-alpha.9 | 2025-01-22 | none listed |
| 0.1.0-alpha.10 | 2025-01-29 | union variant names changed |
| 0.1.0 | 2025-01-31 | none listed |